**Q: What does "Did not re-enter your worktree" mean in Claude Code, and is recreating the worktree always the fix?**

On an interactive resume, `Did not re-enter your worktree <path>` means Claude Code refused the worktree binding, the session's link to its git worktree, as unsafe. It clears the binding, and the session continues without isolation.

Recreating isn't always right. The message includes the specific refusal, and the fix depends on it: some refusals call for recreating the worktree, others for changing its path. For example, `it contains the protected checkout` means the directory is a parent of your main checkout, so change the worktree path and don't delete the directory. When you do recreate, salvage any changes you need first; the old directory stays on disk.